**I'm fairly new to all this, so bear with me. A teammate told me Plaid Developer Tools only reports usage numbers. Is that really all an agent built with it can pull in?**

No, usage numbers are one of three kinds of data. According to its listing in the Claude marketplace, Plaid Developer Tools "enables developers to build agents that fetch Plaid Link conversion insights, usage metrics, and Item diagnostics using the Anthropic API." Your teammate has the usage metrics right but left out the other two: conversion insights for Plaid Link, and diagnostics for Plaid Items. The listing frames all three as things that an agent fetches, where the agent is one that a developer builds and the API it uses is Anthropic's.